Running Claude in GitHub Actions on a self-hosted GitHub Enterprise Server instance requires manual work: take `examples/claude.yml` from the `anthropics/claude-code-action` repository and adapt that example workflow. Connecting the instance itself happens separately, through the admin setup flow on claude.ai, which an Owner on a Team or Enterprise plan completes. That flow takes the place of `/install-github-app`, the Claude Code command that applies only to github.com.